**Keeping memory files intact on disk, not only in the store**

Attaching a memory store with `access: "read_only"` guarantees that nothing is uploaded to it, but you may also want the downloaded files to stay as they are during the session. In Claude Managed Agents self-hosted sandboxes, currently in beta, you get that by limiting the agent's tools. Leave out every MCP server and custom tool that writes to the sandbox's filesystem, and turn off `bash` for that agent. The `write` and `edit` tools already refuse to touch the store's directory.